**Q: I just want to try a different effort level in Claude Code for a bit. How do I avoid changing my default for good?**

Confirm it with `s`. In an interactive session on your machine, the way you confirm `low`, `medium`, `high` or `xhigh` decides how long it lasts:

* **This session only**: press `s` in the `/effort` slider or the `/model` picker. This needs Claude Code v2.1.257 or later.
* **Saved as your default**: press `Enter` in either one, or type a level after the command, as in `/effort high`.

A saved effort level, which controls how much Claude reasons, is stored per model under the `modelSettings` key in your user settings. Each model keeps its own level, so saving one for a model leaves the others alone.